Rafael runs the web side of an online magazine. He has heard that browsers can now animate page changes and tie motion to scrolling, and he wants his coding agent's answers on these topics to reflect current standards.

The Modern Web Guidance plugin, listed in the Claude marketplace, lets him ask about such features by name. Its examples of specific modern features are View Transitions, Container Queries, Popover API, Anchor Positioning, and scroll-driven animations. When a user asks about one of them, the agent consults the latest standards-based patterns. Rafael can ask how View Transitions might suit the move between articles, or how scroll-driven animations could fit a long feature story. Asking about a named feature is one of the ways to invoke the plugin's skill directly.